**Handing out a tool server versus limiting tool servers**

Lucía supports engineers at an online retailer and has two tickets. One asks that everyone get the company's remote ticketing MCP server in Claude Code without setting it up themselves. The other asks that developers' own lists of approved servers stop counting. She assumed a single setting would cover both.

They take two different keys, each read only from a managed source (settings the organization deploys) and without effect in user or project files.

`managedMcpServers` fits the first ticket. It provides remote MCP servers to every user alongside their own, locks nothing down, and requires Claude Code v2.1.259 or later.

`allowManagedMcpServersOnly` fits the second. When it is `true`, Claude Code respects only the `allowedMcpServers` allowlist from managed settings:

```json
{
  "allowManagedMcpServersOnly": true
}
```